**Q: We have tons of raw tables and query logs. Surely the fastest good way to build a semantic layer is to let an LLM generate the metric definitions from them?**

Anthropic's data team tried exactly that, and it didn't work. As reported in the team's June 2026 article on self-service analytics with Claude, it attempted to bootstrap its semantic layer, the compiled metric and dimension definitions, by having an LLM auto-generate definitions from raw tables and query logs. The output looked plausible but encoded the very ambiguities the team was trying to eliminate. On the team's evals, the result was net-negative compared with a smaller, human-curated layer. The team therefore recommends generating the documentation with Claude while a human owns the definition.